**Q: A zero is a zero. Why wouldn't I just report one failure rate for my Claude app's eval?**

Because zeros can have different causes, and a single rate hides the mix. In an eval of a Claude-powered app, a case might score zero because the model refused, because the harness (the code running the eval) or the serving layer errored, because the attempt timed out, or because the model really couldn't do the task.

When the causes are mixed, the final report of an eval hill-climb, the loop of changing the app and re-running the eval, needs a failure taxonomy. Count these separately:

- refusals
- harness or serving errors
- timeouts
- genuine capability misses

Only the last count describes attempts where capability itself fell short.